**Q: Am I right that the Financial Overview gets the largest page allowance in the cim-builder skill's table of contents?**

Yes, among the sections that have a page range. The cim-builder skill in Anthropic's Investment Banking plugin uses a standard eight-section table of contents for a Confidential Information Memorandum (CIM):

- I. Executive Summary (2-3 pages)
- II. Company Overview (3-5 pages)
- III. Industry Overview (3-5 pages)
- IV. Growth Opportunities (2-3 pages)
- V. Customers & Sales (3-5 pages)
- VI. Operations (2-3 pages)
- VII. Financial Overview (5-8 pages)
- VIII. Appendix

At 5-8 pages, the Financial Overview has the longest stated range. The Appendix is listed without a page range.